**I'm setting up Claude Tag and haven't added anything under Domains yet. I assumed that meant Claude couldn't search the web from our Slack channels, but it just did. Is something misconfigured?**

Nothing is misconfigured. Claude Tag can search the web from a channel with no Domains entry, because the search is Anthropic's built-in web search tool. That tool runs on Anthropic's servers and is not code executing in the channel's sandbox, the isolated environment built for each thread. A search request goes to Anthropic by the same route as the session's model traffic, and the searching happens server-side. The rules of Agent Proxy, the boundary that checks outbound requests from the sandbox, therefore don't apply to web search.